The file `layers-immersive.md` is an example guide to immersive mode in the Zoom Apps SDK Layers API. It lives at `partner-built/zoom-plugin/skills/zoom-apps-sdk/examples/layers-immersive.md` in Anthropic's `anthropics/knowledge-work-plugins` GitHub repository, inside the zoom-apps-sdk skill of the Zoom plugin, a Claude plugin for planning, building and debugging Zoom integrations. The guide describes immersive mode as a way to create custom video layouts that replace the standard gallery view, with participant video feeds, backgrounds and web content positioned anywhere on screen.